**Decision guide: setting up AnythingMCP for a company's systems**

AnythingMCP, a Claude marketplace listing, makes a company's APIs usable by Claude as MCP (Model Context Protocol) tools. Setting it up raises three questions.

**Is the system already covered?** A company that runs German or European business software should check the ready-made connectors first. That group includes weclapp, DATEV, easybill, Billbee, Xentral, Personio, Lexware, Shopware, ScopeVisio, Odoo, Bitrix24 and Deutsche Bahn. SAP is also named in the listing as a system that AnythingMCP connects Claude to.

**If it is not covered, what can be pasted in?** AnythingMCP accepts five kinds of input for an API of the company's own:

- an OpenAPI/Swagger URL
- a WSDL
- a GraphQL endpoint
- a Postman collection
- a database connection string

Tools, schemas and auth are then generated by AnythingMCP. This route works with REST, SOAP and GraphQL, and with PostgreSQL, MySQL and SQL Server.

**Where should it run?** One option is self-hosting, under the AGPL license. The other is the cloud service. In the listing's own description, AnythingMCP is EU-hosted in Frankfurt, GDPR-ready, and built in Freiburg, Germany.

On credentials, the listing makes a statement that covers every call: each one runs with the API keys or OAuth tokens that the user configured, inside the user's own workspace, and AnythingMCP provides a per-tool audit log.